**When a UUID has no checkpoint data behind it**

Not every user message UUID in a Claude Agent SDK stream works as a restore point for rewinding files. A user message that carries a tool result has no checkpoint. Data can also be missing because the original session ran without `enableFileCheckpointing` (TypeScript) or `enable_file_checkpointing` (Python) turned on, or because the application resumed and rewound before that session had properly completed. Each of these situations commonly produces the same error text: "No file checkpoint found for this message".